`/analyze-option-vol`, in the LSEG Financial Analytics Plugin, ends by synthesizing a report with five parts: a vol surface summary table, a Greeks table, an implied vs realized comparison, a vol regime assessment and strategy recommendations. Its output format puts the key vol finding first, which is whether implied volatility is rich or cheap against realized volatility. The surface summary, the option pricing and the detailed comparison come after that finding.